**How URL mode elicitation phishing ends in MCP**

URL mode elicitation phishing happens when an attacker triggers a Model Context Protocol (MCP) server's request to visit an OAuth authorization URL, then gets a victim to complete it. On an unmitigated server, as described in MCP version 2026-07-28, the last steps run as follows. The benign MCP server receives the callback/redirect from the third-party authorization server and assumes it belongs to the attacker's request. It binds the third-party tokens to the attacker's session and identity instead of the victim's. The result is an account takeover.